# Questions Claude Code users ask about Claude Tag

Claude Tag runs the Claude Code engine from Slack: tagging `@Claude` with a task starts a session in a sandbox rather than on your machine.

**Does it act as me, the way Claude Code does?**

Not always. Claude Code uses your credentials. A Claude Tag session's credentials are determined by where you tag Claude. In a channel, Claude acts through admin-provisioned service accounts, while a direct message draws on your account.

**Which mode feels most like my own Claude Code session?**

A one-to-one direct message. It runs on your own claude.ai account and uses the connectors you added there, not the connections an admin configured for a channel. The match concerns credentials. Settings on your machine, such as `~/.claude`, a personal `settings.json` and locally configured MCP servers, never load into a Claude Tag session.

**Should I copy my `CLAUDE.md` rules into Slack?**

Leave them where they are. Conventions about a repository belong in `CLAUDE.md`, which loads when Claude clones a repository granted to the channel and named in your message. Conventions about a channel, such as the format its reports take, belong in channel memory, the instructions Claude reads in every session in that channel.

**What replaces interrupting Claude mid-task?**

A reply in the thread. Claude takes the correction as a message and works it into the task underway. Replies in the same thread continue the session, so there is no `--continue` or `/resume` to run.